**A small slide deck from a written outline**

Two slides and one chart are enough to demonstrate presentation generation on the Claude API while keeping the wait short, and the October 14, 2025 Claude Cookbook Skills tutorial limits its example to that size for this reason. Its user message is a plain outline:

```text
Create a simple 2-slide PowerPoint presentation:
Slide 1: Title slide
- Title: "Q3 2025 Results"
- Subtitle: "Acme Corporation"
Slide 2: Revenue Overview
- Title: "Quarterly Revenue"
- Add a simple column chart showing:
- Q1: $12M
- Q2: $13M
- Q3: $14M
Use clean, professional formatting.
```

Sent to `claude-sonnet-4-6` (the default) in a beta Messages request with code execution, the outline becomes slides through Anthropic's `pptx` skill.